An administrator at a Claude Enterprise organization who wants to see how much each connector was used on a particular day needs an API key with the `read:analytics` scope. With that key, the Claude API returns per-connector usage metrics for the organization, ordered by connector name and split into pages through cursor-based pagination. The call that does this is Get Connector Usage, at `GET /v1/organizations/analytics/connectors`.